**A public URL for a webhook or n8n workflow**

A webhook or an n8n workflow sometimes needs a public URL that does not change, and two separate services sometimes need to be reached through the same domain. Both are tasks a user can hand to Claude once a certain Claude marketplace plugin is added, according to that plugin's listing, which describes the URL as stable and free. The plugin in question is ngrok.